**Logging in to Vault with a service account token**

If you built your own Kubernetes install of self-hosted Claude Managed Agents and its server pod has a service account token, that token can serve as the login to HashiCorp Vault. The Vault role must be bound to the server's own namespace and service account; the sandbox namespace `cma` is the wrong target. Deployments made with the server Helm chart can't log in this way, since their server pods receive no such token, and `approle` is the method that suits them. The token-based setting in `secret_store` is `kubernetes: { role: cma-server }`.